**I'm new to Zoom OAuth. I assumed I get one refresh token when the user authorizes and keep using it until it runs out. Is that how it works?**

No. The Zoom plugin's token-lifecycle guide in anthropics/knowledge-work-plugins explains that Zoom rotates refresh tokens on every refresh. Rotation means that each refresh returns a new refresh token and the one you sent becomes invalid, so it must not be reused. In the guide's example, refreshing with `"xyz789"` returns the access token `"def456"` and the refresh token `"uvw012"`, and `"xyz789"` is then invalid. The new refresh token's lifetime varies. About 90 days is common, but the guide says to treat that as changeable behavior.